**AI security server endpoint: address requirements for Inference hooks**

The AI security server endpoint is the address where Inference hooks, a Claude Enterprise feature, deliver verdict requests. It has to be an `https://` URL on port 443, its host has to be publicly routable, and it has to be reachable without redirects. Reverse-tunnel hosts such as ngrok and similar tunnel services are unsupported, because Anthropic's network policy blocks them. Host the server on a domain you control, and do so for testing as well as for real traffic.